`state-policy/STATES.md` is a checklist in the fraud-detection skill of Anthropic's `anthropics/healthcare` repository, at `plugins/healthcare/skills/fraud-detection/state-policy/STATES.md`. It tracks the scraping of state Medicaid policy documents. Each state gets one table row holding a status box, the state code, the index URL that was discovered, a count of PDFs and notes on how the site can be accessed. A pending row shows `[ ]` and a finished row shows `[x]`. The rows running from South Carolina through the District of Columbia are all marked `[x]`.